**Q: My understanding is that Zoom sends a separate webhook once a cloud recording is ready, apart from the meeting-ended one. Correct? And is there anything for attendance?**

That matches the partner-built Zoom plugin's meeting-lifecycle example. It lists `recording.completed` as its own event, firing when a cloud recording finishes processing, while `meeting.ended` fires when the meeting ends. For attendance, the example lists two events: `meeting.participant_joined`, which fires when a participant joins, and `meeting.participant_left`, which fires when a participant leaves. The example's sample Express.js handler has a case for `recording.completed`, where a comment suggests downloading the recording. It has no cases for the two participant events, so as written they fall through to its default branch and are logged as unhandled.